**Briefing: Full-file requests through the Microsoft 365 connector**

Anthropic's Claude changelog carries an entry titled "Request full Microsoft 365 files," filed under the product Claude and the feature Plugins. The entry announced a change in what Claude can ask for when it uses the Microsoft 365 connector. Claude can now ask that connector for the full file instead of only the text extracted from it. This applies in Claude apps that can save files.

The app condition fits with how the full file is handled. When Claude makes such a request, a copy of the file is saved in the session, and that saved copy is what Claude works from.

Availability was described as a rollout in progress. According to the changelog, the ability is rolling out through the Microsoft 365 connector on Pro, Max, and Ultra plans. On Team and Enterprise plans, it is rolling out to eligible organizations, so the announcement attaches an eligibility condition to those two plans that it does not attach to Pro, Max, or Ultra.

Three things therefore frame the feature as Anthropic announced it: the app has to be one that can save files, the request goes through the Microsoft 365 connector, and the account has to fall within the plans and organizations named in the rollout.